Claude Code's handling of hook output depends on how the output begins. Unless the hook is async, output that doesn't start with `{` is read as plain text, and any JSON later in it is ignored. In this example the first line causes the block decision to be lost:

```text
Shell ready on arm64
{"decision": "block", "reason": "Not allowed"}
```

When the hook exited 0, the transcript displays no error either, so nothing there signals that the JSON was skipped.